**After creating a memory store, I connect it to a session. Does the header switch back?**

*New to Claude Managed Agents and sending HTTP by hand. I used `agent-memory-2026-07-22` for the store itself, and now I'm unsure about the next request.*

Yes, it switches. Attaching a memory store to a session counts as a session call, and session calls use `managed-agents-2026-04-01`. The `agent-memory-2026-07-22` header applies to memory store endpoints, where it replaces the general Managed Agents beta header and where sending both returns a 400. Choose by the endpoint you are calling, whatever the request happens to mention. With the Anthropic SDK this choice is made for you: `client.beta.sessions.*` sends `managed-agents-2026-04-01`, and `client.beta.memory_stores.*` sends `agent-memory-2026-07-22`.